Kwame glues a long policy handbook and one short paragraph into a single string for every request to Claude, although only the paragraph changes. Prompt caching on the Messages API fits this pattern. The Claude Cookbook guide "Enhancing RAG with Contextual Retrieval" (September 13, 2024) sends one user message with two text blocks, shown here in Python:

```python
messages=[
    {
        "role": "user",
        "content": [
            {
                "type": "text",
                "text": DOCUMENT_CONTEXT_PROMPT.format(doc_content=doc),
                "cache_control": {"type": "ephemeral"},
            },
            {
                "type": "text",
                "text": CHUNK_CONTEXT_PROMPT.format(chunk_content=chunk),
            },
        ],
    }
]
```

`DOCUMENT_CONTEXT_PROMPT` wraps the full document in `<document>` tags, and that block comes first and carries `cache_control`. `CHUNK_CONTEXT_PROMPT` holds the chunk and the request for a short context, and has no `cache_control`. With this split, Kwame's handbook is cached and reused across all of its paragraphs, while each paragraph is sent fresh.